**Approving calls one at a time from my Claude Code hook works, but could the hook also add an allow rule while it's approving?**

It can. A `PermissionRequest` hook that returns `behavior: "allow"` may add `updatedPermissions` to its `decision`. That field is an array of permission update entries, each describing a change to permission rules, the permission mode, or working directories. It isn't available on a deny.

You often don't need to compose an entry yourself. The hook's input may carry an optional `permission_suggestions` array in the same format, so you can copy one of its entries unchanged:

```json
{
  "hookSpecificOutput": {
    "hookEventName": "PermissionRequest",
    "decision": {
      "behavior": "allow",
      "updatedPermissions": [
        {
          "type": "addRules",
          "rules": [{ "toolName": "Bash", "ruleContent": "rm -rf node_modules" }],
          "behavior": "allow",
          "destination": "localSettings"
        }
      ]
    }
  }
}
```